# Review comments on a plan to connect BigQuery to Claude Tag

An admin submitted this plan for the Claude Tag BigQuery connector. The data project is inside a VPC Service Controls perimeter.

```text
1. Reuse the existing reporting service account.
2. Save the connector, then think about which channels get it.
3. Pick the allowed datasets in the connector's settings.
4. Allowlist Anthropic's egress IP range in an access level.
5. Keep the downloaded key file and create a spare key.
```

**Step 1.** Create a dedicated service account for the agent instead, in the Google Cloud project that holds the BigQuery data, and create a JSON key for it.

**Step 2.** Reverse the order. This is the first BigQuery credential added from the **Claude's connectors** tab, so saving it turns it on in every workspace and channel immediately. Work out where the connector applies before saving if you want narrower reach.

**Step 3.** No such setting exists. Dataset access is scoped in Google Cloud through the service account's role grants, and later changes are made there without touching the connector.

**Step 4.** Queries will still fail, since they arrive from inside Google Cloud and not from that range. Do not substitute the source project's number either, because it is an Anthropic-owned project that can change without notice. Add an ingress rule that admits Claude's service account.

**Step 5.** Once the connection works, delete the key file that Google Cloud downloaded to your machine, and create no further keys. With the ingress rule in place, any valid key for the account passes the perimeter from any source, including a leaked one.